# Code review: disabling telemetry in a Claude Code managed policy

**Change under review.** A platform engineer proposes this addition to the organization's Claude Code managed settings, the policy that sits above developers' user, project, and local settings. The rollout plan says to publish it in server-managed settings, which the claude.ai console or a gateway delivers.

```json
{
  "env": {
    "DISABLE_TELEMETRY": "1"
  }
}
```

**Comment 1, on the JSON: approved.** The shape is right. `DISABLE_TELEMETRY` sits inside `env` with the string value `"1"`, and that turns off operational telemetry for everyone the policy reaches.

**Comment 2, on the rollout plan: changes requested.** Server-managed delivery alone leaves a gap. Sessions that skip server-managed settings can go on sending telemetry, and a developer with a custom `ANTHROPIC_BASE_URL` in their shell or user settings is one example. Please also ship the block through MDM (mobile device management) or a `managed-settings.json` file so that telemetry is off on the machines themselves.

**Comment 3, on the description: changes requested.** The write-up lists only one effect, and there are two more to record. First, Claude Code will stop sending the usage data behind our analytics dashboard for every developer covered by this policy, so the people who read that dashboard should hear about it before rollout. Second, the same variable switches off feature-flag fetching for those developers.